**The `capp_` prefix and where such an identifier goes**

Identifiers of Claude Tag Bundles begin with `capp_`. To list the Slack channels and Slack workspaces that a particular Bundle is attached to, a Claude API caller places that identifier in the URL, between `bundles/` and `/targets` in `/v1/organizations/claude_tag/bundles/{bundle_id}/targets`. On this beta endpoint, List Bundle Targets, the slot is a string path parameter named `bundle_id`.